Tracking a price, detecting changes, following content updates, or getting an alert when something new appears all call for a check that repeats over time. A recurring monitor does that job, and it can be set on a single web page or on a search topic. Website monitoring of this kind is offered to Claude users by the TinyFish plugin.